A long-time contributor to the Model Context Protocol (MCP) project returns from leave and hears that formal roles and nomination checklists were introduced. She worries that her repository access may have lapsed, and begins gathering old pull request links in case she has to qualify all over again.

She can stop collecting them for that purpose. The change she heard about is SEP-2148, the MCP Contributor Ladder (created 2026-01-15, status Final), which defines roles and advancement criteria from first-time contributor through Core Maintainer. On backward compatibility it is explicit: it establishes new processes without modifying existing structures, and current contributors retain their existing access and standing. Adoption of the ladder did not itself take anything away from her. Because a Final SEP is a historical record of the design as accepted, it does not reflect changes made afterward.